`STATES.md` is the checklist that drives the state Medicaid policy crawl in the fraud-detection skill of Anthropic's healthcare plugin (repository anthropics/healthcare). At the start of every tick, meaning one pass of the crawl loop, Claude reads the file and takes the first row still marked `[ ]` as the next state to work on. When no `[ ]` row is left, the crawl counts as done and Claude stops the loop.